Conversations need to evolve: new instructions arrive, the tool set shifts, and the context grows too large. On Claude Fable 5.2, meeting those needs by rewriting earlier content invalidates `thinking` blocks, since each block is valid only against what came before it. There are supported routes for both cases. For trimming, the route is server-side compaction or context editing. For different instructions or tools, it is a mid-conversation system message, provided the platform supports that feature.